**Q: Two engineers on my team disagree. One says Microsoft Foundry supports on-demand compaction on 17 Claude models, the other says 7. Who's right?**

Both are, because they are describing different offerings. Microsoft Foundry has two model lists for the on-demand compaction beta, and hosting decides which one applies:

- Microsoft Foundry (hosted on Anthropic): 17 models
- Microsoft Foundry (hosted on Azure): 7 models

On-demand compaction is the feature where your application sends a request with the `compaction` parameter and Claude answers with a summary instead of a reply. It has Beta status on the Messages API in both offerings and needs the `compact-2026-09-04` beta header. Find out how your Foundry offering is hosted first, then check your model against the list for that hosting.